# Design note: budgeting context in a Claude Code setup

Every feature added to Claude Code consumes some of Claude's context. The risk goes beyond filling the context window. Excess content also adds noise that makes Claude less effective: skills may not trigger correctly, or Claude may lose track of your conventions. Features differ in when they load and what they cost.

**Paid on every request.** The content of each CLAUDE.md file that loads at session start stays in every request. So do the full instructions of the active output style, which sets Claude's role, tone, and response format. Output styles load at session start and again when you switch styles. The Default style loads nothing.

**Low cost until used.** Skills load their descriptions at session start, and those descriptions appear in every request. A skill's full content loads only when it is used. MCP servers, which connect Claude to external services, load tool names at session start and full schemas on demand.

**Low, with savings elsewhere.** Code intelligence, the language server connection, loads diagnostics after file edits and symbol locations on lookup. It reduces file reads elsewhere.

**Outside the main session.** A subagent loads when spawned, with fresh context and its specified skills, or with the parent conversation in the case of a fork. Its context is isolated from the main session. Hooks run externally and cost zero unless they return additional context.

To keep even a skill's description out of Claude's context, add this to the skill's frontmatter:

```yaml
disable-model-invocation: true
```

For a skill you didn't write, set `skillOverrides` in settings to get the same effect without editing its file.